`$.store.get` belongs inside the callback, immediately before the write, whenever several Claude Code sessions change the same value in a mod's `$.store`. Build the new value from what that call returns, not from a copy loaded at the `session.start` event, which another local session may have made out of date.

```javascript
onPress: async () => {
  const saved = Number((await $.store.get('count')) ?? 0)
  await $.store.set('count', saved + 1)
}
```

A gap remains: if another session's write lands between this `get` and this `set`, that write is lost.